A 300-page PDF is within the page limit of a Claude request whose context window is 1M tokens or more, since that ceiling is 600 pages. With a context window below 1M tokens, only 100 pages are allowed, so the same file exceeds the cap. Separately, the first-party Claude API accepts at most 128 MB per request, and other platforms vary. These are the PDF support request limits, and both cover the entire payload, including content that accompanies the PDFs.